**A catalogue of worked examples in the Claude Managed Agents docs**

Besides cookbooks, the example bank of the launch-your-agent skill (`references/examples-bank.md` in anthropics/launch-your-agent) records examples that appear in the Claude Managed Agents documentation itself. The entries below reflect the bank as collected on 2026-06-14. The file says that live sources win over it, so the current docs take precedence if they differ. Its sourcing rule requires everything in §1–§3 to trace to an official Anthropic cookbook, docs page or blog, while unvalidated ideas go to a backlog.

**Quickstart: coding assistant.** The default agent writes code, runs it and verifies the output file.

**Outcomes page and Skills page: financial analyst.** One example serves both pages, an analyst building a DCF (discounted cash flow) model in .xlsx. On the Outcomes page it is a spreadsheet deliverable graded against a rubric. On the Skills page it illustrates the `xlsx` skill.

**Scheduled deployments page: weekly compliance scan.** The running example has the cron schedule `0 20 * * 5` and the time zone America/New_York. A nightly data sync and a daily digest are also intended uses of scheduled deployments, and the bank credits those two to the launch post.

**Vaults page: per-end-user agents.** Vaults hold credentials. The page illustrates its pattern with a made-up example, "Alice's Slack digest", in which every end user gets a vault of their own and `external_user_id` is stored in metadata.